**Q: I'd like Claude to keep an eye on a page and notice when it changes. I'm guessing the Parallel Search plugin does that for free once it's installed?**

The plugin can do the watching, but it isn't free. Parallel Search, a plugin in the Claude marketplace, lets you set up web monitoring to track changes over time. Monitoring requires sign-in to a Parallel account, and each scheduled monitor run is billed. Besides monitoring, the plugin can search specialized sources as well as the general web. The features that work without an account are Search, Fetch, Decisions and fast image search, subject to usage limits, and monitoring is not among them.